**Q: What was actually wrong with `-32002` in MCP? A dedicated RESOURCE_NOT_FOUND code seems clearer to me.**

The objection was about the numeric range it sits in. JSON-RPC sets aside `-32000` to `-32099` as its "server error" range, reserved for implementation-defined server errors. `-32002` falls inside that block. A meaning that the Model Context Protocol itself defines for every server is protocol-level semantics, and that range is not meant for it.

SEP-2164, the MCP proposal created on 2026-01-28, rejected `-32002` (RESOURCE_NOT_FOUND) on those grounds, even though the specification recommended it at the time and the C#, Rust, Java, Go and PHP SDKs used it. The proposal standardized on `-32602` (Invalid Params) for a missing resource.